Two colleagues read the same list of weakly supported elements, one suing and one defending, and each asks what to do next. The gap list in the civil mode of the claim-chart skill, part of the litigation-legal plugin in Anthropic's claude-for-legal GitHub repository, answers by posture.

For a plaintiff, thin elements defeat the complaint's plausibility under Iqbal/Twombly, the opposition to a motion for summary judgment (MSJ), or the case at trial, so the skill says to close them before the next motion. For a defendant, they are MSJ targets and the basis of a directed-verdict motion, because the plaintiff has to prove each element and "a gap is a defense." Before discovery, they become discovery priorities: the depositions, document requests and interrogatories that turn a gap into `supported` or confirm `none`, the chart's labels for a backed element and one with no evidence.